`permission_error` is the error type of the 403 that the Claude Compliance API returns when a call exceeds the scopes of the key. The message names the scopes the key carries after `Got:` and the scopes the endpoint accepts after `Needed one of:`. Delete endpoints write `Needed: [...]` in that position.

```json
{
  "error": {
    "type": "permission_error",
    "message": "Missing required scopes. Got: ['read:compliance_activities'] Needed one of: ['read:compliance_user_data', 'read:org_audit']"
  }
}
```

This key holds only `read:compliance_activities`.